After a mass spectrometry run, a nutrition postdoc has a list of peaks and needs to work out which small molecules they might be and what is known about them in humans. Two metabolomics skills in Claude Science, Anthropic's research app, split this work. These skills are Python code that, once enabled, let Claude query a public database in response to a plain-language question.

`metabolomics-workbench-database` works against Metabolomics Workbench. It runs m/z (mass-to-charge) lookups, searches RefMet nomenclature, and searches 4,200+ public metabolomics studies. That covers his peak list.

`hmdb-database` works against the Human Metabolome Database and looks up any of 220K+ human metabolites, including their properties, biomarker associations, NMR/MS spectra and pathway membership. That covers the follow-up on each candidate. His organization remains responsible for complying with each public database's own license and use terms.